**Q: We edited the egress allowlist in our Claude Desktop deployment configuration, but `endpoint_changes` in the compliance event says nothing about it. It's a list of hosts, so shouldn't it be there?**

It is reported in a different field. In the Compliance API activity `claude_desktop_deployment_configuration_updated` (from `GET /v1/compliance/activities`), host lists that are not URLs are not treated as endpoint entries, so they never appear in `endpoint_changes`. A change to the workspace egress allowlist is reported under `local_execution_settings_changed`, which gives setting paths and never includes the values, so you will see that the allowlist changed but not which hosts. One other host list is handled differently again: extra sign-in redirect referrer hosts are not reported in this activity at all.